**We're on Claude Enterprise, and I assumed I'd filter members with `roles[]=admin` as I did in our Console org. Are the role names the same?**

They differ. On the Claude API's beta List Users endpoint, `GET /v1/organizations/users`, the values accepted by `roles[]` depend on the organization type. Claude Enterprise organizations accept `user`, `owner`, `primary_owner`, `membership_admin` and `managed`. The `admin` value you used before belongs to the set for Console and API organizations, along with `developer`, `billing` and `claude_code_user`.

For a Claude Enterprise organization, a request for owners and the primary owner looks like this:

```
GET /v1/organizations/users?roles[]=owner&roles[]=primary_owner
```

The parameter is repeatable, and a member whose `role` matches any supplied value is returned.